**Turning a Claude Code session into a shareable live page**

Teammates may want to follow an investigation as it unfolds, or review a pull request through annotated diffs. Claude Code handles this by publishing what the session produces to a private URL as an interactive page, which changes in place as work goes on and can be shared. That page is called an artifact, and a dashboard made from session data is another form it can take. Any plan with Claude Code has the feature.